# How to pre-check Claude project tag values in Python

A local check catches malformed values before they go to the project tag endpoints of the Claude Admin API (beta, header `ce-project-tags-2026-10-09`). A value is the text paired with a tag key on a project.

```python
import unicodedata

def value_problem(value):
    if not 1 <= len(value) <= 256:
        return "length must be 1-256 characters"
    if value != value.strip():
        return "leading or trailing whitespace"
    if value.lower().startswith("anthropic:"):
        return "starts with anthropic:"
    for ch in value:
        if unicodedata.category(ch) in ("Cc", "Cf", "Zl", "Zp"):
            return "control or invisible character"
    return None
```

`Sales, West` passes because inner spaces and commas are allowed. `Anthropic:internal` fails because the prefix rule ignores case. The loop targets tabs, line breaks, other control characters, zero-width spaces, and the joiners inside combined emoji. The category test approximates the rules, so the API's response decides.

The function deliberately rewrites nothing. The API compares values exactly, so `west` and `West` differ, as does the same text in two Unicode forms. A name in `tags` likewise has to equal the tag key's `key`, case included. Project IDs also go out unmodified, since they are opaque strings.

Passing this check doesn't guarantee acceptance. A tag key switched to any value retains its list, and values archived on that list are still refused. The API doesn't return the list for such a key, so the code can't fetch it to screen for those values. Read `allow_any_value` during each run instead of saving it for the next, because an owner can change it at any time.